Ten business days to acknowledge and 45 calendar days to answer in substance are the limits for a CCPA/CPRA request about personal data, and giving notice allows another 45 days. The acknowledgment is counted in business days while the response is counted in calendar days. Of the four regulations in the same timeline table, CCPA/CPRA is the only one with a specified acknowledgment deadline. These numbers are the ones given by the compliance-check skill in Anthropic's Legal Productivity Plugin, which is not legal advice.